Supervision, validation and human judgment are what developers must supply to use AI effectively, in Anthropic's assessment, even though AI acts as a constant collaborator in their work. The company's broader point was that the move to agentic coding (software development with AI agents writing the code) depends on active collaboration. Anthropic stated this conclusion on January 21, 2026, in the article titled "Eight trends defining how software gets built in 2026."